A worker that drops an ID on every 404 could empty its whole backlog of local sessions (sessions run on users' machines) for no reason. While the local session endpoints of the Claude Compliance API are unavailable to a parent organization, all of them fail alike, even the list call, whichever ID is sent. This state can pass, so the queued IDs should be retained. The message to watch for is `Local sessions are not available.`